**Big datasets overflow a model's context window. Does the Coupler.io listing for Claude just cap dataset size to deal with that?**

It claims the opposite. Coupler.io's listing in the Claude marketplace says, under "Analyze big data with AI," that "Coupler.io MCP enables Claude to handle large datasets without limits, so you get complete insights without context window restrictions." Coupler.io MCP is the listing's name for the Coupler.io integration that Claude works through, and a context window is the amount of text a model can take in at once. Treat the statement as the listing's own claim: the page gives no dataset sizes or test results alongside it, and it doesn't explain the mechanism by which the context window restriction is avoided.